Writing a Python application with async functions, for example by using `AsyncAnthropic` or `@beta_async_tool`, is a matter of the application's own code. Letting Claude keep working while a minutes-long tool runs is a separate matter on the Claude Messages API, handled by answering the call with `status: "running"` and sending the real result later. That second mechanism is the feature named async tools. Despite the shared word, the two have no connection.